**Output tokens can be repriced by prompt size on Claude Haiku 5.5**

Even the output of a request gets more expensive when the prompt is too long. On the Messages API, Claude Haiku 5.5 charges 5 times the price for all tokens in a request whose prompt exceeds 100,000 tokens, counting tokens read from or written to the prompt cache. This is long context pricing. A developer avoids it by compacting between tasks, or by relying on threshold compaction. Because that feature's `trigger` defaults to 150,000, lower it: subtract the biggest jump in prompt size between requests from 100,000, then go slightly under the result.